On TypeScript Agent SDK releases older than v0.3.238, sending a session's `initialize` request a second time did nothing for hooks, because Claude Code ignored the `hooks` in each repeat. Those releases also gave no report of the outcome in `SDKControlInitializeResponse`, the type returned by `initializationResult()`. The boolean that reports whether hooks were registered was never present before v0.3.238, and its name is `hooks_applied`.